**What's the "Explore" thing in Claude Code, and why was it added?**

Explore is a Claude Code subagent for searching through your codebase. It was introduced in version 2.0.17 on October 15, 2025. As announced in that release, Explore was powered by Haiku, and its purpose was to search the codebase efficiently in order to save context. The version that brought Explore was also the one that added Haiku 4.5 to the Claude Code model selector. It is a different subagent from Plan, which came to plan mode later, in version 2.0.28 on October 27, 2025.